**How much background belongs in a request to Claude Fable 5?**

*New to prompting. Is "summarize these tickets" enough, or should I say more?*

Say why you're asking. Three pieces of context help: the larger task, the person it's for, and what the output lets them do. Claude Fable 5 tends to perform better with the intent stated, because it can link the task to relevant information instead of working out your purpose alone. A template:

```text
I'm working on [the larger task] for [who it's for]. They need [what the output enables]. With that in mind: [request].
```

For your case: "I'm working on next quarter's roadmap for our product lead. They need to see which complaints recur. With that in mind: summarize these tickets." The habit matters most for long-running agents that draw on several workstreams.